`` `tool_result` blocks must come before other content `` is part of an error message from the Messages API on Claude Platform. It applies to requests that use async tools, meaning requests that have the wait tool, a running result or a late result. A late result is a `tool_result` block that follows an earlier result of the same tool call. The API returns this error when other content, such as text or an image, is placed ahead of a late result in the request's `messages`.